The Video SDK Token Contract Test Spec, a reference file in the partner-built Zoom plugin for Claude, lists four required backend assertions for a service that issues Zoom Video SDK tokens. One of them concerns the token's TTL (time to live), which must be short-lived and policy-compliant. Another concerns bad requests: when the input is invalid, the backend must return a structured 4xx error payload.